# Worked example: reading the turns of a sample Claude Code Report

The file `test/fixtures/sample-turns-expected-output.md` in the GitHub repository anthropics/claude-code-action is a test fixture: it records the Markdown report expected for a sample run in which a debug print statement is removed from a Python file. Its file paths, repository, pull request, token counts, cost and duration are invented sample data.

After the `## Claude Code Report` heading and a "🚀 System Initialization" section reporting "8 tools loaded", a horizontal rule (`---`) leads into the first turn. That turn calls `Read`:

````markdown
### 🔧 `Read`

**Parameters:**
```json
{
  "file_path": "/path/to/sample/file.py"
}
```

**Result:**
```python
def example_function():
    print("Debug message")  # This should be removed
    return "Hello World"

if __name__ == "__main__":
    result = example_function()
    print(result)
```

*Token usage: 150 input, 75 output*
````

The tool name stands in backticks under a `### 🔧` heading, and the parameters are JSON in a code block. This result runs to several lines, and it is shown in its own code block beneath `**Result:**`.

The second turn calls `Edit` with the same kind of heading and parameter block, but its one-line result is written inline after an arrow:

```markdown
**→** File successfully edited. The debug print statement has been removed.

*Token usage: 300 input, 50 output*
```

Turn three uses `mcp__github__add_pull_request_review_comment` and reports `**→** Successfully posted review comment to PR #123`. The fourth turn makes no tool call; it lists the completed steps and still ends with its italic usage line, `*Token usage: 270 input, 60 output*`.

Horizontal rules divide each turn from the next. The report's last part, "✅ Final Result", gives a one-sentence summary and then the line `**Cost:** $0.0347 | **Duration:** 18.8s`, whose figures are placeholders like the rest of the sample values.